A zoo's intranet shows a small icon beside each plugin, chosen from a lookup table keyed on the kinds of component it contains. The developer's code throws if the key is missing from the table, which would blank the whole page.

That design is fragile against the Plugins API for Claude Enterprise, because any of its string values might gain new values at any time. This includes component types, `reach`, scan fields, a marketplace's `source`, and error codes. A client should treat a value that it does not recognize as an ordinary unknown string and carry on.

The developer gives each lookup a fallback: a generic icon with the raw string printed beside it. For an unfamiliar `error_code` in `error.details`, the code handles the error the way it handles that HTTP status.